A GitLab job that runs Claude Code on Amazon Bedrock needs to know which IAM role to assume and which region to use. The role's ARN goes into the CI/CD variable `AWS_ROLE_TO_ASSUME`. The Amazon Bedrock region, such as `us-west-2`, goes into `AWS_REGION`. Both variables are required for the Bedrock setup of Claude Code GitLab CI/CD, an integration that is in beta.